On Monday morning, a developer at a match-report writer for amateur football clubs finds a disconnect call that failed with `503` on Friday. One club has linked again since. Is rerunning the call safe?

It isn't. With Linked billing (Claude Platform OAuth, beta), a `503` from `POST /v1/user_profiles/{id}/unlink` can leave only some connections ended; a connection ties a customer's Claude organization to their user profile. Repeating the unlink with backoff works only within a day of the first request, and it also ends a connection made since. After a day, a repeat can return `200` with an empty list while leftovers keep OAuth tokens or billing access.

Instead, send a revocation request to `auth.claude.com`, using the app's client authentication, for each `connection_id` stored before Friday's call. This works at any time and leaves the club's new connection alone.